**Q: I've worked with plugins before. As I understand it, the lowercase recipe360 item in the Recipe360 plugin is meant for reviewing and auditing data workflows too, not only for running them. Have I got that right?**

Yes. The description of recipe360 in the Recipe360 plugin listing, in the Claude marketplace on claude.com, names four kinds of request that call for it: when a person asks to run, repeat, review or audit a data workflow. Its job, per that description, is to run the person's recipes, meaning repeatable data workflows, through Recipe360, the included component that runs on the user's computer. The description gives the purpose of doing so as making the result "identical every time, on any model, with proof." That outcome is the listing's own claim about the plugin.